**Fable 5.1 and Fable 5 model IDs in Claude Code**

Fable 5.1 and Fable 5 are chosen in Claude Code by model ID. On the Anthropic API, run one of these in a session:

```text
/model claude-fable-5-1
/model claude-fable-5
```

You can also launch with `claude --model claude-fable-5-1`. On other providers, use the provider's own model ID or pin the model with `ANTHROPIC_DEFAULT_FABLE_MODEL`. Fable 5.1 requires Claude Code v2.1.257 or later.